**Q: From what I can tell, the `print()` wrapper in the Long-Horizon Coding Agent Demo covers the agent's session loop but not the container entrypoint. Have I read that properly?**

A: You have. In the archived anthropics/riv2025-long-horizon-coding-agent-demo repository, `LoggingManager` in `src/logging_utils.py` wraps `print()` in `claude_code.py`, adding timestamps and writing to a log file. That wrapping applies only within the agent session loop and does not reach `bedrock_entrypoint.py`.

For `bedrock_entrypoint.py`, the ONBOARDING.md guide says to use `logger.info()` from Python's `logging` module, because CloudWatch does not capture `print()` output when the code runs in AWS Bedrock AgentCore.